**Q: I've heard the Clinical Trial Protocol skill in anthropics/healthcare works out the sample size itself. Does that mean we can skip the biostatistician?**

It does calculate sample size, but the biostatistician is still required. The skill includes interactive sample size calculation, which its README describes as statistical power analysis. It also makes research-driven recommendations drawn from ClinicalTrials.gov and FDA guidance documents. The same README lists biostatistician review and sample size validation as required before proceeding with a clinical study, and it says generated protocols do not substitute for professional biostatistician review. The number the skill calculates is part of a preliminary protocol, and a biostatistician must validate it before the study goes ahead.